**Q: My logs have Claude API IDs starting with `vcrd_` and `vlt_`, and I keep mixing them up. Which one is the vault?**

Going by the sample response of the Claude API's beta Retrieve a Credential endpoint, `vlt_` marks the vault and `vcrd_` marks the credential. The relevant fields, excerpted from that response, are these:

```json
{
  "id": "vcrd_011CZkZEMt8gZan2iYPQfSkw",
  "type": "vault_credential",
  "vault_id": "vlt_011CZkZDLs7fYzm1hXNPeRjv"
}
```

The credential's own `id` begins with `vcrd_`, and the `vault_id` of the vault holding it begins with `vlt_`. The object's `type` is `"vault_credential"`. In the request path `GET /v1/vaults/{vault_id}/credentials/{credential_id}`, the `vlt_` value fills the first slot and the `vcrd_` value fills the second.